**Organization-owned plugins**

Organization-owned plugins are those that the Claude Enterprise Plugins API returns with this owner:

```json
"owner": { "type": "organization" }
```

Such a plugin lives in one of the organization's marketplaces (containers of plugins) and can be managed through the API. Its installation settings, which can be set for the whole organization or for one group, say who can use it. One exception applies: when the plugin's marketplace is synchronized from Git, the API can neither upload to the plugin nor delete it.